A newsletter service runs its own request loop against the Claude API instead of a tool runner. Its `send_email` tool receives the message body progressively, and the developer wonders who confirms the arguments are complete before an email goes out.

In a manual tool-use loop with `eager_input_streaming: true`, the developer does, because the API stops buffering and validating that tool's input. TypeScript code checks the `tool_use` block against its schema:

```ts
const result = schema.safeParse(block.input)
```

Python code uses a pydantic model or explicit type checks. A validation failure is treated exactly like invalid JSON: the tool does not run, and the raw text goes back to Claude in a `tool_result` with `is_error: true`.

A client reading raw SSE (server-sent events) or using cURL has an extra step. It accumulates the `partial_json` fragments, parses them strictly with `JSON.parse`, and then validates the result against the schema.